Basic input and output totals leave two questions open in a Claude API cost profile: how many tokens went to thinking, and how many were consumed by steps the server ran, such as compaction. Some responses include a field for each. Thinking spend is metered directly by `usage.output_tokens_details.thinking_tokens`. Server-side steps have their tokens itemized under `usage.iterations`. When logged responses contain these fields, the profile can read both quantities from them.